# Worked example: working out which model Claude Code is using

Priya returned to Claude Code in early July 2026 with version 2.1.195 installed and wanted to try Claude Sonnet 5.

**Step 1: access.** Claude Sonnet 5 was introduced in Claude Code 2.1.197 (June 30, 2026), and updating to that version was required for access. The release made it the default model in Claude Code. It was announced with a native 1M-token context window and promotional pricing of $2/$10 per Mtok (million tokens) through August 31. Priya updated to 2.1.198 and verified the result:

```bash
claude --version
```

**Step 2: the model picker.** She had never picked a model herself, so she opened `/model` and found an entry labeled "Org default". Support for organization default models had come in 2.1.196 (June 29, 2026). An admin set the model in the org console, and `/model` displayed it as "Org default" or "Role default" to users who had not made their own choice.

**Step 3: delegated work.** Priya remembered the built-in Explore agent running on haiku. Version 2.1.198 (July 1, 2026) ended that arrangement: Explore inherited whichever model the main session used, capped at opus.

**Step 4: thinking.** Her session's extended thinking configuration also carried further than before. In 2.1.198, both subagents (agents that Claude delegates tasks to) and context compaction began inheriting it, which was reported to improve output quality on delegated tasks.